**Q: Once the agent in Ship Your First Managed Agent has memory, can I see what it wrote down? And does it then always skip the investigation the next time?**

You can see the notes, but it doesn't always skip the work. In Part 3 of this Anthropic workshop, the dashboard's Memory page shows what the agent wrote to its notebook, a read-write memory store, along with a version history showing which session wrote the notes. Give a later session the same three on-call pages and the commander, the agent leading the incident, starts from its own notes. Sometimes it answers straight from them in under a minute. Other times it sends the investigator agents back out to re-check what the notes say.